A plan for folding subagents into one agent loop counts as finished, in Anthropic's single-agent-loop-kit, once each of its rows is either ticked or carries a written reason for staying as it is. Alongside that condition, a round of upkeep closes by reporting the deletions, the prompt audit's proposals, the round's comparison and the ownership file. Together these make up "Check in", the last part of Step 5, Upkeep.